**Where do plugin path variables like `${CLAUDE_PLUGIN_ROOT}` actually get expanded in Claude Code? I thought they were for hooks only.**

They reach well beyond hooks. Claude Code substitutes `${CLAUDE_PLUGIN_ROOT}` (the install directory), `${CLAUDE_PLUGIN_DATA}` (the directory that survives updates) and `${CLAUDE_PROJECT_DIR}` (usually where the session started) in these places:

- the content of skills, commands and agents
- hook commands and monitor commands
- MCP server and LSP (language server) configurations

Apart from that text substitution, Claude Code exports the three variables to hook, MCP and LSP processes. A script launched by a hook, or the code of an MCP server, can therefore read them from its environment.